Lovable, the app-building platform profiled in an Anthropic case study, runs on an agentic architecture. Product lead Alexandre Pesant described it this way: "We have a harness around a main agent that can use subagents to orchestrate tasks effectively, with the right models at each step." The main agent reasons about a build and passes smaller pieces of the work to subagents, matching each task to the model best suited to it.